Halfway through a seasonal launch, a furniture retailer's merchandiser, Ada, suspects that some new items have no images and others are missing a vendor. Scrolling through thousands of rows to find them is not practical before the deadline.

With the Merchkit plugin for Claude connected, she can search and inspect the catalog in conversation. Merchkit's Claude marketplace listing says users can find products and data gaps in three ways: by SKU, by attribute value, or by missing data. That search reaches across products, variants, images, vendors and categories. Ada could ask Claude to pull up a specific SKU, to list the items in a category that have a certain attribute value, or to show which products lack images or vendor information, and the answers come from her live Merchkit catalog.